**Q: How do I keep people's old chats in the list when Claude Desktop runs from a temporary profile during a bootstrap outage?**

Match the `deploymentOrganizationUuid` key to what your bootstrap server (the endpoint at `bootstrapUrl` that returns each user's configuration) sends. In the profile that sets `bootstrapEnabled` to `false`, there are three cases:

- If your server sends a `deploymentOrganizationUuid`, add that value to the profile.
- If your server sends none, remove the key from the profile.
- If `bootstrapUrl` points at the Enterprise Admin Console, use the UUID in that URL.

Deploy this change together with the other profile changes, and then have users restart Claude Desktop.